The Claude app can research several travel destinations and build a comparison spreadsheet within one conversation. A user describes the options under consideration, for example Lisbon, Reykjavik, Dubrovnik, Kyoto and Oaxaca for a June trip, and Claude returns a structured spreadsheet. This covers work that would typically take hours across multiple tools: searching sites, taking notes and organizing the data. Web Search should be toggled on in the chat bar first. The new Claude experience has no such toggle, and Claude searches when it helps.